**Need a quick ranking for a slide: platforms by number of models that support background compaction.**

Background compaction (async compaction, a beta Messages API feature that builds a summary while the conversation continues) lists these model counts, from most to fewest:

| Platform | Models |
| --- | --- |
| Claude API | 18 |
| Claude Models on Google Cloud (Google managed) | 17 |
| Microsoft Foundry (hosted on Anthropic) | 17 |
| Amazon Bedrock (bedrock-runtime) | 16 |
| Claude Platform on AWS | 14 |
| Amazon Bedrock | 11 |
| Microsoft Foundry (hosted on Azure) | 7 |

The three AWS entries each have their own count, and so do the two Foundry hostings, so label them separately on the slide. All seven carry beta status.